**Q: I ran `/branch` in Claude Code, the new idea flopped, and now I'm worried my old conversation got overwritten. How do I get back?**

Your old conversation is still there. `/branch` makes a copy and switches you into it, and the original session stays unchanged on disk and remains listed in the session picker, which `/resume` opens when run with no argument.

The confirmation that Claude Code printed after `/branch` shows two session IDs: one for the new branch you're in and one for the original. Pass the original's ID to `/resume`, or return by name:

```text
/resume <original-name>
```

If the name is ambiguous, `/resume <name>` reports an error. In that case, use the ID or choose the session from the picker.